Dmitri does quality assurance for an internal Claude Code plugin, and his team keeps its evaluation cases in a folder called `quality/evals`. He needs to tell the tooling where to look and wonders whether the strict path rules for plugin components apply.

The manifest key for this is `experimental.evals`, which names a directory below the plugin root:

```json
{
  "experimental": {
    "evals": "quality/evals"
  }
}
```

The `./` prefix is optional here, so `"./quality/evals"` works equally well. That is because `experimental.evals` doesn't count as a component path, and the rules that govern keys like `commands` don't cover it. The value gets checked by `claude plugin eval` at the moment that command runs.

Dmitri should not try to combine several folders by listing them. When the value is an array, only its first entry is used.